`console.warn` is what the Anthropic TypeScript SDK uses for its warnings about a deprecated model or a deprecated `thinking` setting. It does so even when the client has a custom logger configured through the `logger` option. The log level doesn't reliably suppress such output either: deprecation warnings can appear at every level, and that includes `'off'`, which otherwise shows no log messages.